Before recommending a fundraising tool to member organizations, the coordinator of a regional nonprofit association wants to know how many groups have signed up and how quickly.

For Kindora, the Claude-based platform that matches nonprofits with funders, Anthropic's case study gives the timeline. Kindora launched its beta in August 2025, the month after co-founder Justin Steele first tried Claude Code. Fifty nonprofits signed up in the first week. By the end of the beta period that fall, 200 had joined.

The case study then reported 328 nonprofits on the platform within months of the beta launch. Monthly signups roughly doubled from January through March 2026. The coordinator can cite 328 as the count at the time Anthropic published that account.